`subtxType` is an optional filter on a TRES Finance rollup rule, the kind of rule that merges repetitive sub-transactions into one daily or monthly entry. It holds either a `FinancialAction` enum value, such as `REWARD`, `NATIVE_TRANSFER` or `TOKEN_TRANSFER`, or null. For gas/fee rollups the tres-rollup-rules skill of the TRES Finance plugin for Claude Code says to leave `subtxType` null and to use `fees: ONLY` instead.